**Which model is answering after a refusal?**

Once a declined request has moved to a fallback model, the conversation stays there for about an hour: later requests go directly to that model. No handover is reported on those responses, so `claudeHandovers` doesn't reveal who answered them. In `ClaudeForFoundationModels`, Anthropic's beta Swift package for Apple's Foundation Models framework, the serving model is found by reading `claudeModelID` on the response entry in the session's transcript. For token counts, a declined attempt is left out and only the serving model's tokens are included, which is what `session.usage` reports.